**Worked example: why half-right answers failed a RAG evaluation**

The Claude Cookbook guide on retrieval augmented generation (RAG), published July 2, 2024, recorded an evaluation in which Claude 3.5 Sonnet judged answers generated by Claude 3 Haiku against reference answers. Four questions, each with a two-part reference, show how that judge handled a missing or swapped item.

**1. Interactive ways to learn Claude's capabilities.** The reference listed the Claude Cookbooks and the Developer Console with its prompt generator tool. The generated answer named the Cookbooks but offered "Claude for Sheets usage examples" as the second way. Verdict: incorrect.

**2. Ways to experiment with Claude.** Here the reference pair was claude.ai and Anthropic's web Console. The generated answer got claude.ai, then gave the Quickstart guide and an API call as the other method. Verdict: incorrect, because the difference was one of substance and not of wording.

**3. Required fields.** The reference required "index" and "delta", where "delta" contains the type and text. An answer of "type" and "text" omitted "index" and flattened the structure. Verdict: incorrect.

**4. Prompt engineering tutorials.** Anthropic offered a GitHub tutorial, which covered prompt engineering concepts with examples, and a lighter-weight version in Google Sheets. The generated answer identified both and preserved the distinction between them. Verdict: correct.

Across these cases, Claude 3.5 Sonnet marked an answer incorrect whenever a critical item was absent or replaced, even when the rest of it matched the reference.